A team lead named Amara is reviewing a contractor's add-on for Claude Code before sharing it with her developers. It only needs to check the state of the Git repository, yet she suspects it lets far more run unprompted.

The add-on is an Agent Skill, and its SKILL.md frontmatter (the YAML block at the top) contains `allowed-tools: Bash`. The `allowed-tools` field pre-approves tools so that Claude can use them without asking while the skill is active. Listing `Bash` on its own pre-approves shell commands in general, so it should be reserved for skills you trust. Amara's alternative is to narrow the entry to a pattern:

```yaml
allowed-tools: Bash(git status *)
```

With the pattern in place, the pre-approval is limited to matching commands. Anything else isn't blocked by this field and goes through the normal permission settings.